# Desktop extensions in Claude Team and Enterprise organizations

A desktop extension is a local MCP (Model Context Protocol) server that is packaged as an `.mcpb` file and installed by a member in Claude Desktop. Because it runs on the member's own computer, it can use the files and tools on that machine. Until an administrator sets limits, each member decides which extensions to install, so an organization should decide which ones it wants to allow.

On Team and Enterprise plans, administrators have three broad options: supply members with extensions that the organization builds, restrict members to a list, or turn extensions off. Four controls carry out these options, and they can be combined.

**Upload** makes the organization's own extension available for members to install from the directory in Claude Desktop.

**Allowlist** lets members install the extensions that appear on the organization's list.

**Block all** makes extensions stop working for accounts in the organization. It is a beta for Enterprise plans only and needs Claude Desktop 4.29.0 or later. An Owner, or a member whose custom role has **Owner access**, sets it.

**Device keys** apply to a computer. An IT administrator sets them to turn off extensions on that computer, to turn off the directory there, or to stop members from installing unsigned extensions there.

Every control has limits. The allowlist, for instance, should not be the only thing controlling what runs on a computer, and it does not guard against someone tampering with local MCP file contents after installation. Turning extensions off on a particular computer is the job of a device key.